Replies within replies make up the discussion threads that a forum archiving tool asks Claude to reconstruct. The developer described nesting with `"$ref": "#"`, saw no error from the Claude API, and assumed the design was approved.

Acceptance here doesn't mean support. The API lets a reference to the root schema through when it sits outside `$defs` and `definitions`, yet structured outputs, which bind the reply to a JSON schema, do not support recursive schemas. A tree should be returned as a flat array whose items each name their parent:

```json
{
  "type": "array",
  "items": {
    "type": "object",
    "properties": {
      "post_id": { "type": "string" },
      "parent_id": { "type": ["string", "null"] }
    },
    "required": ["post_id", "parent_id"],
    "additionalProperties": false
  }
}
```

The opening post has a null parent, and the tool rebuilds the thread from the IDs. Some rules and limits differ on Claude 5.5 and earlier models.